**Q: Need to combine several PDFs into one. How does Claude's Basic Docs plugin handle that, and do the files get uploaded?**

A: The Basic Docs plugin includes `basicdocs-merge-pdf`, a component meant for when a person asks how to merge, combine or join PDFs. The merging itself takes place on basicdocs.app/merge-pdf. According to the Claude marketplace listing, the files are joined in the order the person chooses, the joining happens in the person's browser, and the files are never uploaded.